The developer of an internal sales dashboard wants it to call the company's self-hosted Claude Managed Agents server. Users have already signed in to the dashboard, so she would like to reuse the tokens it holds instead of asking for a second login.

This is controlled by `audiences`, a required field in each `auth.issuers` entry, where the server's accepted OpenID Connect issuers are listed. It names the values that a token's `aud` claim can carry. Adding the dashboard's client ID makes the server accept tokens that the application already holds.

```yaml
auth:
  issuers:
    - name: corporate
      issuer_url: https://login.example.com
      audiences: [sales-dashboard-client-id]
      roles:
        - group: sales
          role: user
```

She should first trace where those tokens travel. The server accepts such a token from anyone who holds one. Listing the client ID is therefore appropriate only if the dashboard's tokens go nowhere else.